**If Claude Code writes a change at JPMorganChase, what stops it from approving that change itself?**

An automated gate does. At JPMorganChase, thousands of automated tests and approval gates check every code change. The automated gate returns a hard pass or halt, and the pipeline enforces that result, so Claude cannot sign off on its own work. Responsibility also stays with humans: people at the firm remain accountable for every production change. Anthropic laid out these controls in its November 9, 2026 article about the firm's expansion of Claude Code.